Resizing or compressing images, trimming conversation history and dividing big documents into chunks are the three ways to get an oversized request accepted by the Claude API. They apply when the body exceeds the maximum size or the image data is too large, which the API reports as 413 `request_too_large`. Exceeding the model's context window is a separate failure, a 400 `invalid_request_error` reading `prompt is too long`.